Full-history sending is the practice to follow when a router or a fallback reassigns a Claude Messages API conversation to another model. The request to the new model carries the whole conversation. This holds in both directions between the two recent Haiku models: a move from Claude Haiku 4.5 to Claude Haiku 5.5 retains the reasoning, and on a move back the API itself discards the Claude Haiku 5.5 thinking blocks (reasoning content) that Claude Haiku 4.5 can't read, without returning an error.